**If the token in my vault is wrong, the session stops right there, doesn't it? I was counting on that as my failure signal.**

Don't rely on a halt. Claude Managed Agents (beta) stores vault credentials exactly as you provide them and does not validate them until session runtime. An invalid credential then shows up during the session as an authentication error or a downstream error. That error is emitted, but it does not block the session from continuing.

Two things follow for your code. A successful create call says nothing about whether the secret works, and a session that keeps running says nothing about whether its authenticated calls succeeded. Watch for the emitted error instead. This holds for all credential types.